**Questions and Answers on MyGeotab MCP**

**What is it, and where is it found?**
MyGeotab MCP is a plugin with a listing in the Claude marketplace on claude.com, under the tagline "Bring your fleet into Claude — analyze, manage, and act." Its role is to carry live fleet data from MyGeotab into Claude.

**How are questions about the fleet handled?**
According to the listing, the plugin answers fleet questions in plain language, as part of the user's AI workflow.

**Which trends does the listing mention?**
It names two, speeding and utilization, and says the plugin can surface both.

**Does the plugin deal with reports?**
Generating reports is one of the actions that the listing says users can take without leaving the conversation with Claude. Five tool names refer to reports directly: `GetReportData`, `GetReportSchedules`, `GetReportTemplateWithoutDetails`, `GetReportStorageFile` and `GetReportStorageFileFromCloud`. A tool called `GetExcel` is also listed.

**Are dashboards covered?**
Two tools carry the word in their names, `GetDashBoard` and `GetDashboardJson`. With the five report tools and `GetExcel`, they make eight tools named for reports and dashboards.

**Which tools are named for media?**
There are two of them, `GetMediaUrl` and `DownloadMediaFile`.

**What else can a user do from the conversation?**
Besides generating reports, the listing says a user can acknowledge faults and set up zones and rules.